Testing a language-learning app that opens foreign news articles, a developer sees Claude request `example.com/news`, then `back`, then a `file:` address. The handler passes all three to the browser unchanged.

In the browser use tool (`browser_toolset_20260801`), your handler for the `navigate` member tool is the place to sort these out, because the Claude API doesn't filter the URLs Claude opens and can't reject one for you. Accept `"back"`, `"forward"`, and `"reload"` as history keywords. Treat a URL without a scheme as `https://`. Then parse it and answer any scheme other than `http` or `https` (`javascript:`, `file:`, `data:`, `chrome:`, and so on) with an error result. Use a URL parser, not a string prefix. In Python:

```python
from urllib.parse import urlparse

def check_url(url):
    url = url.strip()
    if url in ("back", "forward", "reload"):
        return url
    if not urlparse(url).scheme:
        url = "https://" + url
    if urlparse(url).scheme not in ("http", "https"):
        raise ValueError("scheme not allowed")  # return as an error result
    return url
```